Rejecting a past departure date with a message that states today's date takes code beyond a format regex. In TypeScript with the `zod` validation library, a `superRefine` callback chained after `.regex(/^\d{2}\/\d{2}\/\d{4}$/, "date must be in dd/mm/yyyy format")` does it:

```typescript
.superRefine((dateStr, ctx) => {
  const date = parseDateFr(dateStr);
  if (date.getTime() < Date.now()) {
    ctx.addIssue({
      code: z.ZodIssueCode.custom,
      message:
        "Dates must be in the future. Current date is " +
        formatDateFr(new Date()),
    });
  }
  return true;
})
```

This check belongs to the `departureDate` schema of the flight booking tool that SEP-1303, the Model Context Protocol (MCP) proposal of 2025-08-05, gives as its example.